**I maintain a hardcoded list of Claude models that allow web search. Is there something better?**

There is: ask the Models API, which reports the capabilities of Claude models. Look up the model you plan to call and read this value:

```
capabilities.server_tools.web_search.supported
```

It tells you whether that model accepts the web search tool, the Claude API feature that lets Claude fetch real-time web content and cite it. Because you can read it before sending any Messages API request, your code can decide up front whether to add a `web_search` entry to `tools`, rather than depending on a list that you have to update by hand.